Controlling which agent, MCP and custom tool calls may run is possible on every platform that lists Claude Managed Agents support for it, for all models and in beta. The list consists of Amazon Bedrock, the Claude API, Claude Models on Google Cloud (Anthropic managed) and Claude Platform on AWS. A team moving an agent to Amazon Bedrock should expect different defaults for agent and MCP toolsets that have no policy set. The feature to look for on all four is permission policies.